**One traced client and one quiet client**

An application can keep OpenTelemetry spans on one Anthropic SDK client and drop them on another. Spans default to on, so only the quiet client needs a setting. One case for it is an SDK that some other library is tracing already. The option is `open_telemetry` (`openTelemetry` in TypeScript, Java and PHP; `OpenTelemetry` in C#; `option.WithoutOpenTelemetry()` in Go; `.open_telemetry(false)` in Rust), and its environment variable setting is `ANTHROPIC_OPEN_TELEMETRY=false`. A Python example:

```python
from anthropic import Anthropic

traced_client = Anthropic()
quiet_client = Anthropic(open_telemetry=False)
```